An interview-practice coach has two back-end services: one posts to `/v1/messages` and the other to `/v1/chat/completions`. A staffing agency has agreed to pay for its own usage, and the developer plans to put the agency's token into the shared HTTP client that makes every Claude API call.

Part of that plan works. With Claude Platform OAuth, which is in beta and can change, a request on either of those endpoints that carries a `billing:attribution` connection's access token is billed to that connection's customer. The identity stays on the app's side: the token authenticates as the app's operator service account, while the agency pays.

The shared client is the problem. This access token works only on a specific list of endpoints, and any endpoint outside that list refuses it. The developer should attach it per request, to calls that the agency directed and that the token supports.